About 15-20 Canva designs per minute is a safe ceiling under a hard cap of 100 requests per minute for each token. The estimate rests on roughly 5 calls per design, made up of one autofill request, one export request and around 3 rounds of polling for job status. Checking more often than every 3-5 seconds uses up quota and does not finish a job sooner. These figures are from the Canva API reference in Anthropic's canva-creator skill, in the small-business plugin.